**Matching requests can still miss the cache**

Two consecutive Claude API requests may agree on everything up to the final cache breakpoint, and the second may still fail to read from the prompt cache. A monitor that treats "no divergence found" as success would overlook that case, so hits should be judged from the `usage` fields. In cache diagnostics, the opt-in server-side comparison offered on some platforms, the "no divergence before the last breakpoint" outcome is expressed as `diagnostics: null`.